Tomás maintains a script that groups records of Anthropic staff access by the team whose data was involved. It keys on a workspace UUID and crashes whenever the workspace or end-user value is empty.

His records come from the `anthropic_access` activity in the Compliance API feed, `GET /v1/compliance/activities`, which is logged when an Anthropic employee accessed customer data under a permitted reason. Empty values are normal there. `user_profile_id`, a tagged ID such as "uprof_01HX...", is present only when the accessed data was created under a user profile. `workspace_id`, a tagged ID such as "wrkspc_01HX...", is not set when the data is not attributed to a workspace.

The field he keys on, `workspace_uuid`, holds the workspace's ID as a UUID and is deprecated. He should switch to `workspace_id` and put records without one into an "unattributed" group.